Datadog and Netlify joined Claude Marketplace as new development infrastructure listings, according to Anthropic's Claude changelog entry of November 4, 2026. Claude Marketplace collects partner tools and services that teams use with Claude. The two were part of a wider set of additions that also covered security, creative, and productivity work and brought the total to over 25 partner agents and products.